A game studio's tools engineer, Hana, has written five plugins for Claude Code. Her current distribution method is a zip file on a shared drive, which colleagues download and unpack by hand. She wants one place that lists all five so that Claude Code can install from it.

What she needs is a plugin marketplace. In Claude Code, a marketplace is a catalog of plugins, and Claude Code fetches it from one of three kinds of location: a git repository, a URL, or a local path. Hana's studio already keeps its code in git, so a repository suits her.

A marketplace has to be registered on a machine first. Once it is registered, Claude Code can install plugins from it. To register it on every machine in the studio, an administrator adds it under `extraKnownMarketplaces` in managed settings, the organization-wide policy.